**Cheat sheet, please: thinking-off value per model, for Claude Opus 5, Claude Sonnet 5.5 and Claude Haiku 5.5.**

Two values cover the three models, both sent in the request's `thinking` field:

| Model | `thinking` value | Effort |
|---|---|---|
| Claude Opus 5 | `{"type": "disabled"}` | `high` or lower |
| Claude Haiku 5.5 | `{"type": "disabled"}` | `high` or lower |
| Claude Sonnet 5.5 | `{"type": "between_tools"}` | `high` or lower |

Claude Sonnet 5.5 is the odd one out, since it takes `between_tools` in place of `disabled`. The ceiling on `output_config.effort` is shared: with thinking off, all three models reject `xhigh` and `max` with a 400 error. Either lower effort to `high` or use adaptive thinking, `{"type": "adaptive"}`.